A marine scientist, Rosa, spent the morning analyzing salinity readings with Claude and then left for an afternoon of meetings. Returning to the chat, she notices that the data Claude had been working with is no longer loaded, and she worries that something broke.

Rosa is using Claude Science, a set of plugins and interactive viewers for analyzing data, searching the literature, and exploring results in a Claude chat. When such a chat sits idle, data loaded in memory may be cleared. It doesn't happen in every case, but it can after a break like hers.

The fix is to carry on in the same chat. Claude can load the data again when Rosa continues, so she sends her next question about the salinity readings.